An error result on a call doesn't always come from your application in a Claude Managed Agents (beta) session with async tools. The server can close the call, such as at an interrupt. A denied call also gets an error result, and so does a built-in or MCP call that fails. If the call's work must not continue, stop it in your own code.